An imaging specialist at a core facility is weighing two directions. She could point a method that she already runs at a disease question, or she could spend years inventing a way to see something that no instrument shows yet.

Her choice matches a split in the Intuition Pumps framework, part of the scientific-problem-selection skill in Anthropic's Bio-Research plugin. Under the Measurement pillar, Logic means novel applications of existing measurement tools, for example using tissue clearing to study liver fibrosis. Technology means new measurement capabilities, for example developing tissue-clearing techniques or super-resolution microscopy. Tissue clearing appears on both sides: developing the technique is Technology, and applying it to liver fibrosis is Logic. Her first option is Measurement Logic and her second is Measurement Technology. The framework says that noticing which one resonates can help identify a scientist's niche.